A QA engineer named Tomasz checks his document-search assistant by comparing each reply with a reference string. Good replies keep failing because they use other words or add a helpful sentence.

A Claude judge that grades on substance fits this problem. The Claude Cookbook guide on retrieval augmented generation (RAG), published July 2, 2024, used one in its end-to-end evaluation: Claude 3.5 Sonnet compared each Generated Answer with a Correct Answer. In the recorded run it marked answers correct despite different wording or extra detail, as long as they did not contradict the Correct Answer or leave out critical information. One answer about image input added file size limits and a maximum number of images, and it passed. Another used a numbered list where the reference used prose, and it also passed. Tomasz can replace string matching with this comparison, expecting different absolute scores on current models.